An agent session is proposing prompt edits, round after round, for a bicycle-repair diagnosis app on the Claude API. The developer asks the same session for one HTML page with everything about every eval case, and adds that it should look at the weakest rows for ideas.

Two limits from Claude Platform's eval hillclimb workflow apply here. The eval has a held-out set, the test split, and the session that proposes changes must not see its content. Because that session also builds the extra results page (a static HTML page beyond `report.html`), the page cannot show everything: test-split transcripts, artifacts and judge explanations appear only as links. The second limit covers what does appear. Nothing the page shows about a test case may feed the next change, so a weak test row is not material for the next prompt edit.